Sometimes a single Claude Managed Agents session needs a different model, system prompt or tool set from the one its agent defines. Those three settings live on the agent object (created in the Anthropic Java SDK with the beta call `client.beta().agents().create()`), yet a change limited to one session is possible. The session supplies its `agent` parameter in the form called `agent_with_overrides`.